**How do I tell whether Anthropic has blocked one of my end customers on the Claude API? And can I get all of them at once?**

Look at the customer's user profile. User profiles are how a platform, gateway or reseller tells Anthropic which end customer each API request is for, and they live under the `/v1/user_profiles` endpoints. Since October 21, 2026, profiles have two fields, `enforcement_status` and `enforcement_actions`, that show whether Anthropic has restricted or banned that customer.

For the bulk view, you don't need to inspect profiles one by one. List your profiles with the `enforcement_status[]` filter to find those that have an open restriction or ban.